Estate-sale organizers use an inventory app to photograph a whole house, and Claude drafts the listings. Small rooms go through. A garage with 32 full-size camera photos returns an `invalid_request_error` whose message mentions "many-image requests".

That error appears when a Claude API request has more than 20 images and at least one of them is too large for the stricter per-image dimension limit that then takes effect. The tighter limit covers every image in the request, not only those past the twentieth, and the error message states its current value in pixels. This is why a photo accepted in a 10-image request can be refused in a 32-image one.

Either of two fixes works on all platforms. The app can resize each photo so that neither width nor height exceeds 3,000 px, or it can split the garage into requests of 20 or fewer image and document blocks.